Halfway through rewriting a library in a new language, a contractor notices that the original mishandles some odd input. He can fix it in five minutes, and he asks whether he should.

The ruling in Run 1 of the Claude Code Migration Kit was to wait. In that 2026-06-10 port of toml 0.10.2 from Python to TypeScript, the quarantined native translator independently found 2 behaviors in the upstream Python library that were classified as defects for porting purposes. One was invalid TOML emitted near control characters, and the other was a crash on a leading control character. The run notes list both as upstream issue candidates. The ruling, now rulebook amendment A2.1, has three parts: reproduce the behavior bug-for-bug, mark it `BUG(port)`, and fix it only post-parity, once the port matches the original.